Deal Desk's `starter/` and `solution/` apps, both part of Anthropic's Claude Managed Agents workshop in anthropics/cwc-workshops, differ only in the route handlers under `app/api`. Their UI, lib and config are identical. From inside `solution/`, this command compares the two sets of handlers:

```bash
diff -ru ../starter/app/api app/api
```

The handlers are TODO stubs in `starter/` and fully implemented in `solution/`.